A development associate at a literacy charity has signed up for a training session on Claude and asks her manager what to have open on her desk, and whether she will only be watching.

For Anthropic's webinar "Claude for Nonprofits: A Staff Guide to Making Claude Useful on Day One," the instruction is to bring the piece that's due. The webinar page says that for most people at the time of the session this is the year-end appeal. The demonstration itself runs on the data of a made-up nonprofit. She will not only watch, because attendees do the first step alongside the presenters as Claude learns where their things live and how their organization writes. The 45-minute session is built to be useful the same day, and attendees leave with one piece to send that week.